# Decision guide: team workflows touched by the Claude Code 2.1.268 release notes

The release notes for Claude Code 2.1.268 (September 10, 2026) also covered Claude Tag, Code Review and Claude Code on the web. Three everyday choices were affected.

**Reply to a Code Review finding, or resolve it?**
If you want later reviews to stop counting the finding as open, resolve its thread. A reply alone did not have that effect. Follow-up reviews began stating this in a note placed under the list of still-open findings.

**Expect Claude Tag to know something from another channel?**
Claude Tag is Claude in Slack, and it saves notes as memory. After this release, the answer depended on the kind of note:

- Notes saved in a public channel belonged to that channel. Claude no longer recalled them in other public channels.
- Workspace notes stayed shared.

Suppose a team discussed a naming convention in one public channel and Claude saved a note there. Asking about it in a second public channel would not bring that note back, so the team has to restate the convention there unless it is among the workspace notes.

**Treat a new routine as finished?**
When you ask Claude to create a routine from a conversation in Claude Code on the web, read the whole reply. If the routine was created without any connectors, Claude said so and described how to add them, where earlier versions only confirmed the creation. If the routine depends on a connector, follow those instructions.